At a publishing house, Hana wants Claude in the editorial Slack channel to read manuscript records, while Claude in the production channel may also update them. Both go through the same API, protected by the OAuth server she runs.

A Claude Tag authorization server connection leaves that decision to her server. Each identity token's `sub` claim ends with the ID of the agent, meaning Claude's identity in one Slack channel. Her server can use that ID to decide what the agent may do, then issue an access token for it.

Tokens may carry additional opaque claims, and her code should ignore any it doesn't recognize instead of failing on them. Each grant also carries a fresh identity token with a new `jti`, so her server may reject a `jti` it has already seen.